**Oops. The cloud browser went back to Claude before I logged out of a site, and I don't want it acting as me. How do I fix this?**

Take control again and sign out. Open the cloud browser from its card in your Claude chat or task, select "Take control," and sign out of the site. If you got in through another account, such as Google or Apple, sign out of that too before returning the browser.

Until you do, Claude stays signed in to that site in that chat or task and can act as you. If "Take control" isn't showing because the browser has stopped, ask Claude to open the page again. The cloud browser is Anthropic's server-hosted browser, in beta on Pro, Max, and Ultra plans.